# Design Note: One Shared Research Skill for a Product Team in Claude Cowork

**Goal.** Roadmap review should read the same kind of Voice of Customer (VoC) page, a one-page summary of customer feedback themes, no matter which product manager's area it covers.

**Starting point.** The Product Management plugin for Claude Cowork supports feature specs, roadmap planning, research synthesis, stakeholder updates and tracking the competitive landscape. Its discovery skills are already built to group raw signal into themes and rank them. The base for this design is `/synthesize-research`, which produces structured insights from interviews, surveys and feedback. A different skill, `/roadmap-update`, handles the roadmap itself by updating, creating or reprioritizing it.

**Customization.** The shipped skill is a starting point, and a few minutes of conversation adapts it to the team's standards. After a successful run, one product manager either edits it or saves the task as a new skill:

```
Make what we've done in this task so far into a skill, or edit the /synthesize-research skill with my feedback.
```

The customized skill then carries the team's severity scale, standing sources and brief format.

**Cadence.** A scheduled task produces a fresh brief on the Friday before roadmap review. It is created by opening Scheduled in the sidebar or by asking Claude:

```
Set up a scheduled task for every Friday at 4pm: run /synthesize-research against Product/voc-<current-quarter> plus the live Slack and Zendesk sources, and write the brief to that folder as voc-brief-<date>.md.
```

**Distribution.** The customized skill is shared with teammates, so every product manager clusters feedback in the same way.